Marisol, who mostly writes backend services, is starting her first Windows C++ file for handling Zoom audio events. Before she writes a class, she needs to know what belongs at the top of the header.

The Zoom plugin's architecture guide for the Zoom Windows Meeting SDK opens its example `AudioEventListener.h` like this:

```cpp
#pragma once
#include <windows.h>
#include <cstdint>
#include <meeting_service_components/meeting_audio_interface.h>
#include <iostream>

using namespace ZOOM_SDK_NAMESPACE;
```

The four includes appear in that order: `<windows.h>`, then `<cstdint>`, then the SDK's audio interface header, then `<iostream>`. The audio header declares `IMeetingAudioCtrlEvent`, the listener interface that `AudioEventListener` subclasses, and the example's callbacks print their messages with `std::cout`. After the includes comes `using namespace ZOOM_SDK_NAMESPACE;`, and the class declaration that follows refers to SDK types such as `IUserAudioStatus` without a namespace prefix.